# Design note: Bedrock clients for Claude in Go, Java and PHP services

**Context.** Three services call Claude Opus 4.6 on Amazon Bedrock's `bedrock-runtime` endpoint. On this endpoint the model ID prefix decides routing: `global.` selects global cross-region inference, and `us.` selects the US regional (CRIS) endpoint. The design treats the full model ID as one setting, because the rest of the request is identical in both modes.

**Go.** The client option lives in `github.com/anthropics/anthropic-sdk-go/bedrock` and relies on the default AWS credential provider chain.

```go
client := anthropic.NewClient(
	bedrock.WithLoadDefaultConfig(context.Background()),
)

message, _ := client.Messages.New(context.Background(), anthropic.MessageNewParams{
	Model:     "us.anthropic.claude-opus-4-6-v1",
	MaxTokens: 256,
	Messages: []anthropic.MessageParam{
		anthropic.NewUserMessage(anthropic.NewTextBlock("Hello, world")),
	},
})
```

**Java.** Bedrock plugs in as a backend, imported from `com.anthropic.bedrock.backends.BedrockBackend`. It draws on the default credential provider chain as well.

```java
AnthropicClient client = AnthropicOkHttpClient.builder()
    .backend(BedrockBackend.fromEnv())
    .build();

var message = client.messages().create(
    MessageCreateParams.builder()
        .model("us.anthropic.claude-opus-4-6-v1")
        .maxTokens(256)
        .addUserMessage("Hello, world")
        .build()
);
```

**PHP.** This service uses global routing. Changing the model to `'us.anthropic.claude-opus-4-6-v1'` gives the regional version.

```php
<?php

use Anthropic\Bedrock;

$client = Bedrock\Client::fromEnvironment();

$message = $client->messages->create(
    maxTokens: 256,
    messages: [['role' => 'user', 'content' => 'Hello, world']],
    model: 'global.anthropic.claude-opus-4-6-v1',
);
```

**Dependency policy.** Each service pins an SDK release that predates the `2026-10-21` default API version, since models numbered 4.6 or lower don't support that version on Bedrock and can answer with a 400 error.